**Recipe: validate a configured Claude model when a Python service starts**

Suppose a service reads its model ID from configuration and plans to send images, request structured outputs and run at effort `max`. A short check against the Claude Models API at startup confirms that the configured model offers all three.

1. Put an exact model ID in the configuration. Never build one from fragments of a name and version, since incorrect IDs cause API errors. Prefer the alias when the model has one.
2. Retrieve the model with the Python SDK. For `claude-opus-4-8`, `m.id` comes back as "claude-opus-4-8" and `m.display_name` as the friendly name "Claude Opus 4.8", which suits log messages.
3. Guard `capabilities`, which is a typed object or `None`, and only then read `.supported` at the end of each path.
4. Test the specific effort level. The API reports levels one by one under `capabilities.effort`: `max` has its own entry, as do `low`, `medium` and `high`.

```python
m = client.models.retrieve("claude-opus-4-8")   # client: Python SDK client

if caps := m.capabilities:
    needs = {
        "vision": caps.image_input.supported,
        "structured outputs": caps.structured_outputs.supported,
        "effort max": caps.effort.max.supported,
    }
    missing = [name for name, ok in needs.items() if not ok]
    print(m.display_name, "missing:", missing)
else:
    print(m.id, "returned no capabilities object")
```

Other requirements slot into the same dictionary. A service that relies on adaptive thinking adds `caps.thinking.types.adaptive.supported`, and one that uses context management adds `caps.context_management.supported`.